**`is_client_error()` and `is_server_error()` as range guards in Rust**

`error.is_client_error()` is true for every 4xx response in the Claude API Rust SDK, and `error.is_server_error()` is true for every 5xx, such as 500, 504 and 529. Each is written as a guard on the `CallError::Api(error)` pattern:

```rust
match err {
    CallError::Api(error) if error.is_client_error() => { /* 4xx */ }
    CallError::Api(error) if error.is_server_error() => { /* 5xx */ }
    _ => { /* everything else */ }
}
```

`ApiErrorKind` variants name single statuses. For a status that lacks a variant, compare `error.status()` instead.